**Q: Am I right that skills in the claude-for-legal privacy-legal plugin are meant to attach a caveat whenever they cite a privacy deadline or threshold?**

Yes. The plugin's Privacy Currency Watch, a reference file listing the areas of privacy law most likely to have moved since model training, says that a skill citing a privacy rule, effective date or threshold should add this note: "Privacy law is moving — this may have changed since my training. Verify at [source]. See `references/currency-watch.md`." The note says that the law is moving, warns that the point may have changed since training, names where to verify it in place of the bracketed placeholder, and points the reader to the watch file.